# How to add a skill from the directory and use it on a Pro plan

Skills give Claude instructions, scripts, and resources for a particular task, described in a `SKILL.md` file. These steps cover claude.ai and the Claude desktop app.

**1. Turn on code execution.** Open **Settings > Capabilities** and turn on **Code execution and file creation**, which may be labeled **Create and edit files**. Skills need it, and Free, Max, and Ultra plans use the same location.

**2. Open your skills.** In claude.ai, go to claude.ai/customize/skills/yours. In the desktop app, choose **Customize** in the sidebar and then **Skills**, or choose **Plugins** when the sidebar shows that entry instead.

**3. Add the skill.** If it isn't in your list yet, browse the directory at claude.ai/customize/skills and select **Add** on it. Install skills only from trusted sources.

**4. Read it, then turn it on.** Open the skill and read its `SKILL.md` and files first. Then use whichever control you see: **Turn on** or **Enable** on the skill's row or in its three-dot menu, or the switch or **Enable** button at the top of the skill's page.

**5. Use it.** Describe your task in a conversation. Claude loads a turned-on skill when the task matches that skill's description. To make the choice yourself, type `/` in the message box and select the skill.

**If you want to change it.** A skill installed from the directory is view-only, so its contents can't be edited. When its menu shows **Download**, you can download a copy, modify it, and upload it as your own.